**Review comments on a pull request: "Add attestation layer for Claude calls" (Swift, iOS)**

The author's description reads: "Adds our own module that fetches a challenge from Anthropic, calls `DCAppAttestService`, trades the attestation for a token, and refreshes that token on a timer."

**Comment 1: this module duplicates the package.** Our app already depends on Claude for Foundation Models, the Swift package from Anthropic for Apple Foundation Models, and that package is where App Attest is configured for an iOS or macOS app that calls the Claude API. App Attest is the authentication method in which an installation proves that it is a genuine, unmodified build and receives an access token in return. The first time the app uses Claude on a device, the package requests the challenge, attests the device with Apple's `DCAppAttestService`, and exchanges the verified attestation for a token. We have no attestation code to write.

**Comment 2: drop the timer.** Tokens last 1 hour, and the package requests replacements as they expire.

**Comment 3: what our code should contain.** Supply the client ID from the **Overview** tab of our app integration in the Claude Console:

```swift
.appAttest(clientID: "clid_...")
```

The app target also needs the **App Attest** capability under **Signing & Capabilities** in Xcode.

**Comment 4: testing.** Please verify on a physical device. The Simulator cannot perform App Attest, so Simulator runs should authenticate with an API key instead.

**Comment 5: note the beta status in the description.** Claude for Foundation Models is in beta, needs the OS 27 betas, and might change its APIs before the beta ends.